A coffee roaster has started buying beans from a new farm cooperative abroad. Before she can pay them, the cooperative has to exist as a recipient in her Airwallex account, and she also wants to check whether a colleague already added them.

The Airwallex plugin for Claude lists three tools built around the beneficiary, meaning the party who receives a payment:

```
create_beneficiary
get_beneficiary_schema
list_beneficiaries
```

Judging by the names, `list_beneficiaries` fits her check for an existing entry, `get_beneficiary_schema` retrieves the beneficiary schema, and `create_beneficiary` adds a new one. Airwallex's listing in the Claude marketplace also names onboarding suppliers from invoices as one of the plain-language actions the plugin supports, which is close to the roaster's task.